Six qualities define a good discounted cash flow model for the skill that Anthropic publishes for this work. Revenue and margin assumptions should be realistic and grounded in historical performance, and the cost of capital should follow proper capital asset pricing model (CAPM) methodology. Sensitivity analysis should be comprehensive and show valuation ranges, while the terminal value needs a clear calculation with a supporting rationale. The structure should be professional and allow scenario analysis, and all key assumptions should be documented transparently. These criteria form the "Quality Rubric" of the dcf-model skill in the anthropics/financial-services repository.